A deployment pattern for self-hosted sandbox workers in Claude Managed Agents (beta) combines two decisions. The first is how the worker claims work: always-on or webhook-triggered. The second is where each session runs: in process or in one sandbox per session. The self-hosted sandboxes quickstart uses a single `ant` CLI worker that polls continuously and keeps every session in one process, which is the always-on, in-process combination.